# Review: a proposed corporate launcher for an SSH host

**Context.** A platform team uses Claude Desktop on 3P and wants Code sessions on a Linux SSH host to start through its corporate launcher, the organization's program for starting Claude Code. This launcher has to run its own copy of Claude Code. The proposal:

1. Exit with an error if `ANTHROPIC_BASE_URL` is unset.
2. Expect Claude Desktop to hand over the gateway credential.
3. Forward only a short list of chosen options.
4. Ignore Claude Code's exit status.

**On 1: blocks setup.** When Claude Desktop places the engine on the host or checks the one there, its remote server runs the launcher with the engine's path and `--version`, with a time limit. That run carries none of the session variables, so this guard fails it. Users would see `Your organization's launcher on <host> didn't start Claude Code during setup`, the card for a run that failed before the limit.

**On 2: no credential arrives.** Claude Desktop's configuration still supplies the provider and endpoint, but no inference credential and no `inferenceCustomHeaders` are passed. Set `ANTHROPIC_AUTH_TOKEN` for the gateway (or the variable for the provider's credential), and pass on `ANTHROPIC_BASE_URL` or set the gateway's address in its place.

**On 3: forward every option and environment variable.** Before the first message to a release other than the one it passed, Claude Desktop checks that Claude Code received `--settings` and `--managed-settings` and that usage analytics are off. A failed check stops the process and shows `Your organization's launcher started a different Claude Code version`, with details that say which check failed.

**On 4: return the real status.** In the version check, run the passed path with `--version` and exit with Claude Code's status. The session starts only if that run ends with status 0 within the limit.